Claude's reply describes a finished valuation spreadsheet, yet Amara, a data engineer, finds nothing new in her project folder. Her script prints the text blocks of the response and stops there.

Files that a skill generates during a request have to be downloaded in a separate step. The Claude Cookbook notebook "Building custom Skills for Claude" (October 15, 2025) handles this in Python with three helpers imported from its own `file_utils` module:

```python
from file_utils import download_all_files, extract_file_ids, print_download_summary

file_ids = extract_file_ids(response)
if file_ids:
    results = download_all_files(
        client, response, output_dir=str(OUTPUT_DIR), prefix="dcf_model_"
    )
    print_download_summary(results)
```

Here `response` is the result of the `client.beta.messages.create(...)` call that used the skills, and `OUTPUT_DIR` is her output folder. The `if` check means the download runs only when file IDs were found. The notebook passes `prefix="dcf_model_"` for its discounted cash flow workbook and then prints a summary of the downloads.